**Q: We took a backup of our tunnel host on install day. Just swapped in a new connect token. Is the old backup still fine?**

No, take a new one. For a Claude Enterprise MCP tunnel on Docker Compose, keep an encrypted backup of the `data/` directory and renew it each time you get a new certificate authority (CA) or a new token. Your token swap is one of those triggers.

Encryption matters because of what the directory holds: the TLS key, the connect token in `data/connect-token`, and the CA key unless you use your own server certificate. Add "refresh the backup" as a step in whatever procedure you follow for token and CA changes.